**Q: If I tell Claude I want Zoom video in my web app, the Zoom plugin's `ui-toolkit/web` skill just assumes the UI Toolkit is the right tool, correct?**

A: No, it makes room for an earlier decision. The `ui-toolkit/web` skill in the partner-built Zoom plugin is background reference for the prebuilt Zoom Video SDK UI Toolkit on web, and it tells Claude to prefer another skill, `choose-zoom-approach`, first when the user might still need the Zoom Meeting SDK instead. So if it is still open whether your app calls for the Meeting SDK or the Video SDK UI Toolkit, the instruction is to begin with `choose-zoom-approach`.